Porting a meeting-summary service to Node.js, a contractor reaches the point where her code has to sign its connection to Zoom's live media stream. She has her app's client ID and client secret but is unsure what to hash.

The RTMS connection reference in the Zoom Plugin, a partner-built Claude plugin in Anthropic's knowledge-work-plugins repository, gives the recipe. A Zoom RTMS signature is an HMAC-SHA256 digest, keyed with the client secret and written in hex. The signed message joins three values with commas, in this order: client ID, meeting or session ID, stream ID.

```javascript
const crypto = require('crypto');

function generateSignature(clientId, idValue, streamId, clientSecret) {
  const message = `${clientId},${idValue},${streamId}`;
  return crypto.createHmac('sha256', clientSecret).update(message).digest('hex');
}
```

Here `idValue` is `meeting_uuid` for meetings and webinars and `session_id` for Video SDK. She generates the signature before connecting to the signaling WebSocket.